# Troubleshooting: a CMEK key won't attach on Claude Platform on AWS

**Symptom:** attaching a customer-managed encryption key (CMEK) from AWS KMS to a workspace fails. Claude Platform on AWS has no **Verify** step, so attaching is when a problem with the key shows.

**Print the policy and compare it with the one on the setup page.**

```bash
aws kms get-key-policy \
  --region <REGION> \
  --key-id <KEY_ARN> \
  --policy-name default
```

**Check how the policy covers the workspace.** A policy that lists workspaces needs this workspace added to each list. For a policy with no such lists, the `aws:SourceArn` condition must match this workspace's ARN. Don't remove that condition.

**Look for `aws:SourceAccount`.** Anthropic's calls to your key send only the source ARN. Remove the `aws:SourceAccount` condition from both service principal statements, and keep `aws:SourceArn`.

**Consider the timing.** Selecting the key while creating the workspace fails when the policy lists workspaces, since it can't list one that doesn't exist yet. Create the workspace without the key, then add it to the key policy.

**Check the key.** It must be enabled and single-Region, and it must be in the same AWS account and region as the workspace.

**Check your own permissions.** The principal you're signed in as needs `kms:DescribeKey`, `kms:Encrypt` and `kms:Decrypt` on the key.

**If it still fails,** open CloudTrail in the key's account and find the denied `kms:` event. The event shows the calling principal and, for cryptographic calls, the encryption context. Fix the cause and click **Save** again.